A developer building a transcription service on a Linux server joins a Zoom session through her code, but the functions that should hand her unprocessed sound never fire. She has checked her own logic twice and wants to know what the machine itself might lack.

The PulseAudio setup guide in the Zoom plugin's video-sdk skill (partner-built/zoom-plugin in the anthropics/knowledge-work-plugins GitHub repository) points to a system dependency. According to that guide, the Zoom Video SDK for Linux requires PulseAudio for raw audio functions: "Without it, audio raw data callbacks will not work." Raw audio callbacks are the hooks through which the SDK passes audio data to an application. So before she rewrites any code, she should confirm that PulseAudio is present on the server, since its absence alone explains silent audio callbacks.